A developer at a travel agency puts a "View hotel" link on each card of a results panel shown in chat. She wrote it as an ordinary anchor that opens a new tab, and it doesn't open. Switching to a script that opens a window fails too.

The widget-templates reference of the `build-mcp-app` skill (mcp-server-dev plugin, anthropics/claude-plugins-official) explains why. An MCP app widget, an HTML interface rendered inline in chat, runs in an iframe, and according to the reference the sandbox blocks both `window.open` and `<a target="_blank">`. Outbound links go through `app.openLink` instead, where `app` is the widget's instance of the `App` class from `@modelcontextprotocol/ext-apps`. Her card's click handler should call `app.openLink` rather than rely on either blocked route. The reference lists this among its carousel patterns that tested well.